`id` is a read-only attribute of `anthropic_beta_claude_tag_slack_channel`, the Anthropic Terraform provider's resource for a Claude Tag Slack channel. It is the channel's identifier and starts with `slch_`. It does not change while the channel is set up, with one exception: a channel that is not configured can get a new one. A channel that is removed and set up again also has a new identifier. The old one keeps returning 404, and the new one is found by looking the channel up by its Slack identifiers.